A company's internal contract-search tool sends Claude requests through an in-house gateway. The gateway wants its own token, and the Claude API behind it wants a key. The tool used to configure both on the client, which the upgraded library rejects.

SDK clients for API version `2026-10-21` hold one credential, so the key travels as an explicitly set `X-Api-Key` header. In C# v13, keep `AuthToken` and set `X-Api-Key` with `ExtraHeaders`. In Go v2, keep `option.WithAuthToken` and set `X-Api-Key` with `option.WithHeader`. In Java v3, set both headers directly:

```java
AnthropicClient client = AnthropicOkHttpClient.builder()
    .putHeader("Authorization", "Bearer " + gatewayToken)
    .putHeader("X-Api-Key", apiKey)
    .build();
```

The gateway needs a change too. It should remove its `Authorization` header before forwarding, because the Claude API expects one credential for each request.